A malformed URL in a tool's input is something the model should hear about. In the Anthropic TypeScript SDK, the tool's `run` function reports it by throwing an error whose content is limited to a string or text blocks. Other content causes the Claude API to reject the error result. The class for this job is `ToolError`, exported from the beta path `@anthropic-ai/sdk/resources/beta/messages`. In this fragment, `isValidUrl` is application code and `input` is the argument passed to `run`.

```typescript
import { ToolError } from "@anthropic-ai/sdk/resources/beta/messages";

// inside the tool's run function
if (!isValidUrl(input.url)) {
  throw new ToolError(`Invalid URL: ${input.url}`);
}
```